The dd-meeting-prep skill in Anthropic's anthropics/financial-services repository proposes a set of questions for a customer reference call, in which a customer of the target company is interviewed. The customer is asked how it found the company and why it chose it, what alternatives it evaluated, what the company does well and where it could improve, and how likely it is to renew or expand, along with what would change that. The last question is "If they raised prices 10-20%, how would you react?"